`transcripts_storage` can be left out of an Admin API attach request as a fallback in Enterprise Frontier Safeguards (beta) on Claude Platform. Whichever error refused your bucket in that field, you may send the same request minus the field. Acceptance means that `safeguards_storage` alone is attached. Acceptance isn't guaranteed, though, since Anthropic can answer the shorter request with `transcripts_storage_required`.